In some repositories git worktrees are impractical, yet Claude Code normally moves each background session into one before it changes files. You can have those sessions skip that step and make their edits straight in your working copy. Put the following in `.claude/settings.json` for the project:

```json
{
  "worktree": {
    "bgIsolation": "none"
  }
}
```

This assigns the value `"none"` to the `worktree.bgIsolation` setting and disables worktree isolation for background sessions in that repository.